**Fetching a project document's metadata from the command line**

To see a project document's filename, hash, size and creator from a terminal, two values are needed: the document's tagged ID and a compliance API key. Put them in `DOCUMENT_ID` and `ANTHROPIC_COMPLIANCE_API_KEY`, then run this curl command, which sends the key as a Bearer token along with an `anthropic-version` header:

```bash
curl https://api.anthropic.com/v1/compliance/apps/projects/documents/$DOCUMENT_ID/metadata \
    -H 'anthropic-version: 2026-10-21' \
    -H "Authorization: Bearer $ANTHROPIC_COMPLIANCE_API_KEY"
```

The request goes to the Claude API compliance endpoint called Get project document metadata.